A hobbyist writing a stock comparison script in Python wants one call that looks up two share prices and works out a valuation ratio, without filling the prompt with unrelated finance articles. They expect a long configuration block.

The Claude web search tool with dynamic filtering needs only a `type` and a `name`. Dynamic filtering means that Claude runs code to keep just the relevant results, and it is the default on `web_search_20260209` and later. It works with Claude 4.6 and later models, including `claude-opus-5-6`, and with Claude Mythos Preview. Using the Messages API and the Python SDK:

```python
client = anthropic.Anthropic()

response = client.messages.create(
    model="claude-opus-5-6",
    max_tokens=4096,
    messages=[
        {
            "role": "user",
            "content": "Search for the current prices of AAPL and GOOGL, then calculate which has a better P/E ratio.",
        }
    ],
    tools=[{"type": "web_search_20260318", "name": "web_search"}],
)
print(response)
```

The API provisions the code execution by itself, so `tools` holds a single entry.